A bookkeeper sorts expenses partly by judgment. She skips the receipt check for recurring subscriptions and picks between two categories based on what she knows about each vendor. None of that reasoning is visible in her clicks, so a silent demonstration would show Claude what she did but not why.

When she records a skill in Cowork in Claude for Mac (Pro, Max, Ultra, and Team plans), she should talk through the work. Narration gives Claude context that it can't get from the screen alone, such as why a step is skipped or how she chooses between two options. To narrate, she leaves the microphone on. The microphone control lets her mute it or choose a different input, such as her headset. Anything she says is captured, so she should keep passwords and secrets out of the narration.